**I've been avoiding `/clear` in Claude Code because I figured it wipes my conversation for good. Does it?**

It doesn't put the earlier conversation out of reach. `/clear` starts a new conversation, and you can resume the previous one with `/resume`. It is a session command, which means you type it inside Claude Code after it starts, not at your shell prompt:

```text
/clear
```

When you want to go back to what you were discussing before, type this in the running session:

```text
/resume
```